The developer of a property valuation chatbot has already started a conversation on a message thread when she decides that slow appraisal lookups should run in the background. She tries to add the wait tool, the tool entry that lets Claude wait for async calls on the Claude Messages API, to the fourth request. There is no place for it.

A thread starts with a create request, and every later request is a continue request. Continue requests can't send `tools`, so the wait tool has to be declared on the create request.

For a thread that began without it, replay the conversation in a new create request that declares the wait tool. One caution applies: the replay changes `tools`, so on some models the `thinking` blocks must be left out of the replayed conversation.